Samir is debugging a checkout page that had been open for some minutes before his automation connected to it. He asks for the page's logged errors through the Claude beta Messages API, gets nothing back, and is tempted to call the page clean.

That conclusion is unsafe. The `read_console` tool in the `browser` toolset returns console output, namely log entries, errors and warnings, with one line per entry. It covers only what has accumulated since the driver attached to the tab and since the last read. The API reference warns: "An empty result does not mean no traffic for a tab that predates attach."

Samir's tab existed before the attach, so earlier activity is outside what the tool reports. A second call also covers only the entries that arrived after his first read.